# Troubleshooting: damaged files in the Claude Desktop offline package on Linux

**Applies to:** Claude Desktop on third-party (3P), installed from the offline `.deb` on Ubuntu 22.04 or later. That package carries two built-in components, the VM workspace bundle and the Claude CLI binary.

## Symptoms

What you see depends on the `disableAutoUpdates` setting. When it is `true`, the wording of the error identifies the damaged component:

| Message | Damaged component |
| - | - |
| **Failed to start Claude's workspace**, then text that begins **Claude couldn't install a file from its own package** | VM workspace bundle |
| Text that begins **Claude Code's files are missing or damaged** | Claude CLI binary |

Without `disableAutoUpdates`, the app first attempts to fetch a replacement file from `downloads.claude.ai`. On a network that blocks that host, you get a download error in place of the messages above. The remedy doesn't change: reinstall the package.

## Fix

1. List the damaged files from a terminal.

   ```bash
   dpkg --verify claude-desktop
   ```

2. Reinstall from the `.deb` that matches the installed version.

   ```bash
   sudo apt install --reinstall ./claude-desktop-offline.deb
   ```

   On a device that receives the package from your own apt repository, use this command in place of the one above:

   ```bash
   sudo apt-get install --reinstall claude-desktop
   ```

3. Restart the app.

If you aren't sure which version is on the device, `dpkg-query -W claude-desktop` prints it, and an offline version ends in `+offline`.